**My Claude Code "path escapes plugin directory" error ends with `EACCES`. I can't see anything pointing outside the plugin. What am I missing?**

That error also appears when Claude Code couldn't confirm a path is inside the plugin, and an `EACCES` ending points to directory permissions. Restore your execute permission on every directory that leads to the file or folder named in the path.

Work through it in two passes. Start with the directories above the path. Then, for each symlink you come across, follow it and check the directories leading to its target as well. This repair is specific to `EACCES`; a message ending in a different error code has its own causes and steps.